**The `portfolio` command in Anthropic's private-equity plugin**

Anthropic's GitHub repository anthropics/financial-services holds reference agents, skills and data connectors for investment banking, equity research, private equity and wealth management. Part of the repository consists of vertical plugins, which bundle skills, slash commands and data connectors by financial-services vertical. The private-equity plugin includes a command named `portfolio`, defined in `plugins/vertical-plugins/private-equity/commands/portfolio.md`. The file reads in full:

```markdown
---
description: Review portfolio company performance
argument-hint: "[company name or path to financial package]"
---

Load the `portfolio-monitoring` skill and analyze a portfolio company's performance against plan — KPIs, variances, and red flags.

If a company name or file is provided, use it. Otherwise ask the user for the portfolio company and financial data.
```

The header between the dashed lines has two fields. The description states the purpose, "Review portfolio company performance", and the argument hint shows the expected input, either a company name or a path to a financial package.

Two instructions make up the body. The first directs Claude to load the `portfolio-monitoring` skill and measure the company's performance against plan, looking at KPIs (key performance indicators), variances and red flags. The second settles the input: Claude uses a supplied company name or file, and when there is none, it asks the user for the portfolio company and the financial data.

According to the repository's README, nothing in the repository constitutes investment, legal, tax or accounting advice, and its agents draft analyst work product for review by a qualified professional.